**I'm setting up a `types.ts` for a new Claude project. Should I define my own shapes for messages, responses and tools there?**

Leave those out. The Claude API TypeScript SDK, `@anthropic-ai/sdk`, already ships types for API data structures, and you should use them everywhere instead of redefining equivalent interfaces. Examples include `Anthropic.MessageParam` for entries in the `messages` array, `Anthropic.Message` and `Anthropic.Tool`.

```typescript
import Anthropic from "@anthropic-ai/sdk";

const history: Anthropic.MessageParam[] = [];
const tools: Anthropic.Tool[] = [];

function printText(response: Anthropic.Message): void {
  for (const block of response.content) {
    if (block.type === "text") console.log(block.text);
  }
}
```

Those three are only a sample. The same rule covers all API data structures: reach for the SDK's type rather than a hand-written copy.